At a company selling inventory-forecasting software, an analyst needs to watch token spend on Claude Platform on AWS without changing settings. The team lead has been emailing him screenshots each week.

The Developer role in the Claude Console fits. Claude Platform on AWS offers two Console roles. Developer gives read access to usage, cost, and rate limit information, which covers the analyst's need. Admin opens every Claude Console page and setting available for Claude Platform on AWS. The role is selected on the Claude Platform on AWS page in the AWS Console at sign-in.

The role isn't the whole picture. On pages such as **Workspaces**, **Agents**, and **Credential vaults**, the IAM policies of the signed-in principal decide what can be viewed and managed, for Admin and Developer alike. The lead therefore reviews the analyst's IAM policies as well.